**Is there a recorded Anthropic talk introducing Cowork, and who gives it?**

Yes. Anthropic offers an on-demand webinar titled "The Future of AI at Work: Introducing Cowork." Two people from Anthropic present it: Boris Cherny, who is Head of Claude Code, and Mikaela Grace, who works in Applied AI. Because it is listed as on demand, viewers aren't tied to a live session time. Cowork is the product that Anthropic describes as bringing the execution power of Claude Code to everyone, and in the webinar Cherny and Grace cover why it exists, what problem it solves, and how teams can start using it.